**Q: How do receivables, inventory and payables move from one period to the next in the model-builder plugin's 3-statement-model skill, and which lines are plugs?**

Each account has a roll-forward with one plug, a line solved as the balancing figure. The skill's formula reference in Anthropic's anthropics/financial-services repository sets them out as follows. Ending accounts receivable (AR) is prior AR plus revenue from the income statement, minus cash collections, which are the plug. Ending inventory is prior inventory plus purchases, the plug, minus cost of goods sold (COGS) from the income statement. Ending accounts payable (AP) is prior AP plus purchases, minus cash payments, the plug. Purchases in the AP schedule are not a second plug: they come from the inventory calculation.